# Code review: changing a Google Cloud credential in a Claude Tag Bundle

The change under review updates a Claude Tag Bundle credential of type `gcp_service_account_key` through the Claude API's beta Update Bundle Credential endpoint. With this type, Claude Tag uses a Google Cloud service-account key to get an access token and sends that token to the outside service. The author wants to act as a Google Workspace user and to add a second host. The credential currently allows `api.example.com`.

Submitted body:

```json
{
  "allowed_hosts": ["reports.example.com"],
  "auth": {
    "type": "gcp_service_account_key",
    "subject": "ops@example.com"
  }
}
```

**Correct as written.** The `type` matches the credential's existing type, which is mandatory. Omitting `scope` (the space-separated OAuth scopes) is fine, because for this type and for `oauth2_jwt_bearer` an omitted field is unchanged. Only `bearer` and `basic` are replaced whole. The `subject` is a Workspace user's email address, as expected; null would act as the service account.

**Problem 1: `key` is missing.** The service account's JSON key file is required when another `auth` field changes or when the credential starts matching new requests. This update does both. The API never returns `key`, so supply it from your own copy.

**Problem 2: the host list drops a host.** `allowed_hosts` is the whole list, so this body removes `api.example.com`. The list takes 1 to 100 entries, each a hostname or `*.` plus a domain.

Revised body, built with `jq`:

```bash
jq -n --rawfile key service-account.json '{
  allowed_hosts: ["api.example.com", "reports.example.com"],
  auth: {
    type: "gcp_service_account_key",
    subject: "ops@example.com",
    key: $key
  }
}'
```